Moving a real-estate listing writer to Claude Sonnet 5.6 (`claude-sonnet-5-6`) looked like a one-line change, until every request came back with a 400 error. The old code finishes each conversation by writing the first words of Claude's reply itself.

That technique is a prefill: an `assistant` message placed last in `messages`. Only Claude 4.5 and earlier models that aren't retired accept it. For Claude Sonnet 5.6, `messages` has to end with a `user` message. What replaces the prefill depends on what it was for:

* JSON matching a schema calls for structured outputs.
* Any other format gets described in the system prompt, the request's `system` field.
* Skipping a preamble means asking there for a direct answer.

A system prompt instruction doesn't guarantee how the response opens, so the code should check the text. `assistant` messages earlier in the conversation aren't prefills and can stay.